Two timing problems affect streamed conversations on Claude message threads (beta, header `message-threads-2026-08-12`). One is moving too early: the response `id` is known from the `message_start` event, but continuing from it while the stream is still open risks a 404. The other is a continue stream that is cut off. Retry with an identical request first, and fall back to replaying the whole conversation in a new create request if the API answers `thread_continue_in_flight` or `thread_already_continued`. In both cases the deciding question is whether the `message_stop` event has arrived.